# Choosing a default cloud environment in Claude Code

When you create a cloud session from the Claude Code CLI, for example with `claude --cloud`, the session needs a cloud environment. The setting `remote.defaultEnvironmentId` names the one to use by default. Its value is a string holding an environment ID. The key is unset by default, and in that state Claude Code picks an environment from your list.

You often don't need to type the key yourself: choosing an environment with the `/remote-env` command makes Claude Code write it to your user settings, `~/.claude/settings.json`. In JSON the key is nested under `remote`. This file selects an Anthropic-hosted environment:

```json
{
  "remote": {
    "defaultEnvironmentId": "env_0123abcd"
  }
}
```

The prefix of the ID tells you which kind of environment it is, and the two kinds follow different rules.

**Anthropic-hosted IDs begin with `env_`.** They are valid in any settings file, and standard settings precedence applies. A repository whose project settings (`.claude/settings.json`) contain an `env_` ID therefore overrides the pick stored in your user settings.

**Self-hosted IDs begin with `ccpool_`.** Claude Code accepts them only from user settings, from managed settings that an organization deploys, or through the `--settings` flag. A `ccpool_` ID in a repository's project settings or local settings (`.claude/settings.local.json`) is ignored. The restriction stops a checked-in file from steering sessions onto a self-hosted environment that you didn't choose. `/remote-env` shows which value was ignored.

A per-session override also exists. Passing `--environment` with a `ccpool_` ID takes precedence over `remote.defaultEnvironmentId`, but only for the one cloud session that it creates.